How much thinking should a warranty-claims assistant do per message? Its developer wants sound decisions, quick replies, and a bill that fits the budget, and has been trying to balance these by adding "be brief" or "be careful" to the prompt.

On Claude Fable 5.1, the primary control for this trade-off is effort, a setting that balances intelligence, latency, and cost. It has five levels: `low`, `medium`, `high`, `xhigh`, and `max`. The default is `high`.

The developer should begin at `high` and then run the other four levels against the product's own evals, meaning a test set of real claims with known good outcomes. Comparing accuracy, response time, and spend at each level shows which one suits the claims workload. That choice comes from the app's measured results rather than from the level's name.